Over one morning, an executive assistant asks where a spec is stored, who is handling a launch, and when a contract was signed. Each question needs a different kind of hunt. The search-strategy skill in Anthropic's enterprise-search plugin therefore begins by having Claude classify the question into one of seven query types, because the type determines the search strategy.

The seven types, with the skill's example phrasing, are Decision ("What did we decide about X?"), Status ("What's the status of Project Y?"), Document ("Where's the spec for Z?"), Person ("Who's working on X?"), Factual ("What's our policy on X?"), Temporal ("When did X happen?") and Exploratory ("What do we know about X?"). By that scheme, the assistant's three questions are Document, Person and Temporal, in that order.